The Fast Decision Tree in the Cobrowse runbook of the Zoom plugin for Claude maps Zoom Cobrowse symptoms to likely checks. For an invalid token, it says to check the JWT (JSON Web Token) claim names and the signing secret. For an agent who cannot find the PIN, it points to a wrong PIN source or a wrong session order.